# Worked example: one query with a failing tool in the Kotlin MCP client

A developer has finished the Model Context Protocol (MCP) client tutorial in Kotlin and wants to try it with a JVM server. After `./gradlew build`, either command starts it:

```bash
java -jar build/libs/kotlin-mcp-client-0.1.0-all.jar path/to/server.jar
./gradlew run --args="path/to/server.jar"
```

A Python `.py` server, or a Node server such as `build/index.js`, would be passed to the JAR in the same position.

The developer types a query. The client, which gets the tool list from the MCP server, sends the query and the tool descriptions to the Claude model configured in `MODEL`. Suppose the response holds two `tool_use` blocks, each one a request to run a tool. The client executes both through the server.

In this run the second tool fails. `mcp.callTool` does not throw in that case; it returns a result whose `isError` flag is set. The client checks the flag on each result and forwards it:

```kotlin
ContentBlockParam.ofToolResult(
    ToolResultBlockParam.builder()
        .toolUseId(toolUse.id())
        .content(result.content.filterIsInstance<TextContent>().joinToString("\n") { it.text })
        .apply { if (result.isError == true) isError(true) }
        .build(),
)
```

Next, the client replays the assistant turn and puts the successful result and the failed result into one message. The tool descriptions go along with this request too.

What follows depends on the next response. If it contains no `tool_use` blocks, the loop ends and the answer is displayed. If it contains more, another turn runs, up to the limit `MAX_TOOL_TURNS`. Leaving that limit in place ensures that a run which goes on requesting tools ends with a message the developer can see.